Suppose your company requires outbound connections to pass through an HTTP forward proxy at `proxy.example.corp`, port `3128`, and you run an MCP tunnel stack for Claude Enterprise. The tunnel client and the setup component can each reach Anthropic through that proxy once they know where it is. Write the address with an `http://` prefix, which gives `http://proxy.example.corp:3128`, and supply it to both components in the environment variable `HTTPS_PROXY`.